**Retiring a spreadsheet of resource IDs**

Each time the team behind a warehouse-inventory assistant creates a Claude Managed Agents resource, someone copies its ID into a shared spreadsheet so that later updates reach the right one. Rows get missed and duplicates pile up.

The `ant apply` command in Anthropic's `ant` CLI (version 2.18.0 or later) does this bookkeeping. Given resource definition files, it prints a plan, creates or updates whatever differs, and records each resource's ID in `claude-lock.json`.

```sh
ant apply agents/summarizer.md environments/cloud.yaml
```

Commit `claude-lock.json` to the repository. The next run reads it to update the same resources instead of creating duplicates, so teammates and CI need the same copy. The first run writes the file in the directory where the command is run, which should be the repository root.